**Budget updates trigger automatic resumption**

A budget update on a Claude Managed Agents (beta) session does more than change a number: work that paused when the session reached its cap resumes automatically. This holds for both kinds of update, namely replacing the cap with a new `max_list_cost` (in cents, so "500" is $5) and removing it with `"budget": null`. Only sessions created with a budget accept these updates, and the removal can't be undone.